Part of a technical writer's job at a consultancy is telling client teams what changed in the tools they use. This week a client asks whether the Zoom plugin for Claude got any easier to set up and read, apart from changes to its file layout and servers.

Three documentation and metadata changes appear under "Unreleased" in the changelog of the partner-built Zoom plugin in anthropics/knowledge-work-plugins, which helps plan, build and debug Zoom integrations. Claude-facing installation and connector documentation was added. Skill metadata was tightened; skills are the `SKILL.md` workflows under `skills/`. Maintainer-facing wording in user-facing docs was reduced.

For setup, the writer points the client to the README's Installation steps: install the directory as a local Claude plugin, then export bearer tokens before using the MCP servers defined in `.mcp.json`. Her note labels the three changes as unreleased, as the changelog does.